Deepak maintains a data pipeline repository and notices that the latest push on one pull request got no review from Claude. The push came from PR Steward, and he suspects a broken integration and starts drafting a bug report.

Nothing is broken. Claude Code's Code Review explains the gap in the title of the **Claude Code Review** check run on the pull request. When that title is **Code review skipped: PR Steward's own push**, the push wasn't reviewed because the organization chose to skip Code Review on PR Steward's pushes. The skip is the result of that organization choice. If Deepak wants this particular pull request reviewed regardless, he comments `@claude review` at the start of a new top-level comment, provided he has write, maintain, or admin permission on the repository.